**Creating the secret that blocks outsiders from an MCP server**

To keep outsiders from calling an MCP server's tools, you can create a single long password, one time, and keep a copy somewhere the server can read. In Python, this call is one way to produce the value:

```python
import secrets

api_key = secrets.token_urlsafe()
```

Whoever adds the server in the Claude app or Claude Code then enters the same value during setup, and Claude includes it in each request to the server. This long password is the MCP server's API key.